Privacy masking in the Zoom Cobrowse SDK, the feature that hides sensitive fields from agents, covers some kinds of page content and not others. The zoom-cobrowse-sdk skill, in the partner-built Zoom plugin of the GitHub repository anthropics/knowledge-work-plugins, marks text nodes, form inputs and select elements as supported. It marks images and links as not supported for masking.